`TryPickSucceeded` and `TryPickErrored` form an `if` / `else if` pair for branching on a Claude message batch result in the Anthropic C# SDK. Each declares an `out` variable for use in its branch: `ok` for the success and `failed` for the error.

```csharp
if (item.Result.TryPickSucceeded(out var ok))
{
    // use ok
}
else if (item.Result.TryPickErrored(out var failed))
{
    // use failed
}
```

A canceled or expired result enters neither branch. Catching those requires additional checks with `TryPickCanceled` and `TryPickExpired`.